**My automation library already gives each page a handle string. Must I convert it to something like `tab-1`?**

No conversion is needed. Claude's browser use tool (`browser_toolset_20260801`) leaves `tab_id` values to your application, and any stable, non-empty string is acceptable. The library's page identifier works, and so does a counter you increment yourself. `tab-1` is only an example, not a required format.

One rule concerns reuse: don't give an identifier to another tab while an earlier result still lists a tab with that `tab_id` as open. If your library can recycle handles, check for this or map handles to your own counter. The value also has to fit the API's limits for the `browser_state` block that reports tabs: at most 4,096 characters, with no control characters or Unicode line or paragraph separators.